**Where the article on Jared Sires belongs**

The account of a seller with no coding experience who rebuilt his sales team's workflows using Claude Code appeared on June 5, 2026. Its subject is Jared Sires, and it covers his email-drafting application CLAFTS (Claude Drafts) along with the Sales plugin he packaged for Claude Cowork. Anthropic published the piece as one of several stories, and it closes by telling readers to stay tuned for more in the series, which is named "How Anthropic uses Claude."